Writing `%40` solves one URL problem when upgrading self-hosted Claude Managed Agents from 0.16.0 or earlier, but only for three settings: a credential profile's `base_url`, the AWS endpoint, and the server's `ANTHROPIC_BASE_URL`. An `issuer_url` with the same problem needs a different address, obtained from the identity provider. In all four places, what keeps the server from starting is an `@` that comes after the host.